Compliance review cases, along with notices and items, became supported in Anthropic's Python SDK on 2026-11-24. Data controls managed by Google arrived that day too, covering two kinds of resource: Google Cloud projects and user profiles. The release that delivered this set of additions was 2.14.0, published one day after 2.13.0.